Which pages came back when Claude searched for hotel rates? A developer at an events company is building a recap tool for Cowork sessions and wants to list both the question sent to the web and the hits.

Only half of that is available. The Compliance API's local session messages endpoint, offered to Claude Enterprise organizations, returns the tool call as a `tool_use` block, with the search query inside its `input` (a JSON-encoded string). The web search results are non-text items, so the matching `tool_result` block replaces them with a single entry reading `[N non-text item(s) not shown]` and sets `truncated` to `true`.

The code execution tool is handled the same way: the code that ran is visible in `input`, and its non-text output is collapsed into that one entry. The recap tool can list queries and scripts, but not the results themselves.